**Is there a built-in phone number format for strings in Claude structured outputs?**
*I spotted `"format": "email"` in a colleague's schema and hoped for a sibling.*

Phone numbers aren't on the list. Structured outputs, which hold Claude's response to a JSON Schema, support ten string formats. Four cover time: `date-time`, `time`, `date` and `duration`. Five cover addresses: `email`, `hostname`, `uri`, `ipv4` and `ipv6`. The last is `uuid`.

For other shapes, put a regular expression in `pattern`:

```json
{ "type": "string", "pattern": "^\\d{3}-\\d{3}-\\d{4}$" }
```

Only a subset of regex features is supported there. Simple patterns work well, while complex ones might produce 400 errors. Claude 5.5 and earlier models differ on some rules and limits.